**Organization or Workspace: choosing the right Claude Console instructions**

Before adding someone in the Claude Console, decide whether the task concerns the whole organization or one particular Console Workspace. For a task within a specific Workspace, the guidance to follow is "Create and manage Workspaces in the Claude Console," an article in the Claude Help Center. When the goal is to bring a person into the overall Console organization, an organization Admin sends the invitation from platform.claude.com/settings/members, the Members page.